The coding agent in the archived riv2025-long-horizon-coding-agent-demo takes 20 to 30 minutes before making its first commit, its CLAUDE.md notes. It accumulates a large batch of files before committing any of them. Once commits exist, pushing is handled by a background push loop and a post-commit hook. The demo's configuration as of 2026-02-26 lists the model as `us.anthropic.claude-opus-4-6-v1`.